A long `switch` statement in a PHP cinema listings bot maps each name Claude asks for to the code that answers it, and the descriptions sent to Claude live in a different file.

The Claude PHP SDK's tool runner, a beta helper that executes tools when Claude calls them, keeps the two halves in one object. `Anthropic\Lib\Tools\BetaRunnableTool` takes a `definition` array with `name`, `description` and `input_schema` (the JSON schema of the parameters), plus a `run` closure that performs the work.

```php
use Anthropic\Lib\Tools\BetaRunnableTool;

$getShowtimes = new BetaRunnableTool(
    definition: [
        'name' => 'get_showtimes',
        'description' => 'List showtimes for a film.',
        'input_schema' => [
            'type' => 'object',
            'properties' => [
                'title' => ['type' => 'string', 'description' => 'Film title'],
            ],
            'required' => ['title'],
        ],
    ],
    run: fn (array $input): string => json_encode(['times' => ['18:00', '20:30']]),
);
```

The object then goes into the `tools` argument of `$client->beta->messages->toolRunner(...)`.